**I invited the wrong person to our organization and they haven't accepted yet. Can I take the invite back through the Claude API?**

Yes. The Claude API has a Delete Invite endpoint for this case: send a `DELETE` request to `/v1/organizations/invites/{invite_id}`, replacing `{invite_id}` with the ID of the invite you want removed. The endpoint deletes a pending invite, which matches your situation, since the person hasn't accepted. When the call succeeds, the response is an object whose `type` is `"invite_deleted"` and whose `invite_id` names the invite that was removed, so you can confirm that the right one is gone.